Which model name should go in a simple tutorial that many readers will run? Samir, a bootcamp instructor writing an example for Anthropic's notebook collection, has an old snippet whose model name ends in a date, and he would like something cheap to run.

The CONTRIBUTING.md of the Claude Cookbooks (anthropics/claude-cookbooks) lists the current Claude models as `claude-opus-5-5`, `claude-sonnet-5-5`, `claude-fable-5-1` and `claude-haiku-5-5`. It calls `claude-haiku-5-5` "a good low-cost default for examples."

The guide says never to use dated model IDs, so Samir's old identifier has to go. It also says to use model aliases when available, for better maintainability. He switches to `claude-haiku-5-5` and can confirm current models at https://platform.claude.com/docs/en/about-claude/models/overview. The guide adds that Claude will automatically validate model usage in PR (pull request) reviews.